The `demand-intake` skill in the litigation-legal plugin (Anthropic's claude-for-legal repository) tells Claude to close its demand-letter intake with a next-steps decision tree, following the `## Outputs` section of the plugin's CLAUDE.md configuration file. The tree has five default branches: draft the X, escalate, get more facts, watch and wait, and something else. Claude is to customize these options to what the skill just produced, because the defaults are "a starting point, not a lock-in." The lawyer picks the branch.